The IT manager of a public library system is comparing two of Anthropic's business plans. He would like staff accounts to be provisioned from his identity system and wants a record of activity to look back on, and he hopes the smaller plan covers both.

It covers neither. The Claude Team plan includes SSO (single sign-on) and domain capture, but not SCIM or audit logs. Claude Enterprise includes SSO and domain capture as well, and adds SCIM provisioning (a standard for provisioning user accounts), role-based permissions, audit logs, custom data retention, the Compliance API and an option for US-only inference, meaning the model runs in the United States. Since account provisioning and audit logs are the two features he cares about, Claude Enterprise is the plan that has them; Team would serve only if SSO and domain capture were enough.